Priyanka administers Keycloak for a wedding-photography gallery service, and she hears about software upgrades only after they happen. She wonders whether that habit could break the album-sorting agents, which run in a self-hosted Claude Managed Agents deployment.

It could, because her realm matches two values in the workload authorization grants that the deployment signs. Each agent's user has an identity provider link whose **User ID** is the grant's `sub`: the deployment's issuer URL with `wimse` in place of `https`, then `/issuers/default/agent/` and the agent ID (a tenant ID, if the operator gives one, replaces `default`). A client profile's `jwt-claim-enforcer` executor limits the `platform` claim to `managed_agents`.

With a new `sub` or `platform`, grants fail until Priyanka updates the links or the profile. She should therefore have the deployment's operator tell her before an upgrade.